**`retrieve`, `update` and `remove` on workspace service accounts**

`client.organization().workspaces().service_accounts()` in the Anthropic Rust SDK has three methods that target a single service account inside a workspace. All three use `/v1/organizations/workspaces/{workspace_id}/service_accounts/{service_account_id}`. `retrieve(ServiceAccountRetrieveParams)` issues a `GET` and `update(ServiceAccountUpdateParams)` issues a `POST`; awaiting either gives a `ServiceAccountWorkspaceMember`. `remove(ServiceAccountRemoveParams)` issues a `DELETE` and gives a different type, `ServiceAccountRemoveResponse`.

```rust
// params: ServiceAccountRetrieveParams
client.organization().workspaces().service_accounts().retrieve(params).await;
```